**How many tools does the Squarespace plugin give Claude, and what do they cover?**

The Squarespace plugin in the Claude marketplace lists 16 tools. Most fall into four groups:

- Domains have two tools, `squarespace_search_domains` and `squarespace_generate_domain_names`.
- Products have six, three for creating physical, service and gift card products, plus get, query and update tools.
- Orders have two, `squarespace_get_order` and `squarespace_query_orders`.
- Contacts have four, for creating, getting, querying and updating.

Those groups account for 14 tools. The remaining two are `account_websites_list` and `squarespace_list_store_pages`. Of all 16, `account_websites_list` is the only one whose name does not begin with `squarespace_`.